**Timeline: selected Claude Code changes from 2.1.296 to 2.1.299**

**Before 2.1.296.** Claude Code limited MCP (Model Context Protocol) server instructions, and the MCP tool descriptions sent up front, to 2,048 characters by default. Its cost figures priced Sonnet 5.5 cache reads at $0.20 per million tokens.

**Version 2.1.296.**

- The default limit on those descriptions and instructions doubled to 4,096 characters.
- Sonnet 5.5 cache reads were repriced at $0.10 per million tokens in four places: `/cost`, the status line, `--max-budget-usd` and the SDK's cost figures.
- The Claude apps gateway accepted a new key, `code`, in `managed.policies[]`. It takes the settings that `cli` takes and applies them in Claude Desktop's Code tab too. When it sits beside `desktop`, Claude Desktop's gateway mode turns on.

**Version 2.1.299.**

- The 4,096-character cut was lifted for one group of servers. Tool descriptions and server instructions from Anthropic's first-party MCP servers at `api.anthropic.com` now reach Claude in full.
- The resume command printed at exit stopped using the session's name and began using its ID, so that pasting the line cannot run anything contained in a name.
- Worktree sessions got a more compact resume command. If the long flags are too wide for the terminal, the line uses `-w` and `-r`.

The description limit changed in both releases: 2.1.296 raised the general default, and 2.1.299 exempted Anthropic's own servers at that host from the cut.